**Can each session in Claude Managed Agents get its subagent roster at start-up, the way I'd pass other options to `sessions.create()`?**

No. In Claude Managed Agents (beta, `managed-agents-2026-04-01`), the roster, meaning the agents a coordinator can delegate to, is part of the coordinator agent's own configuration. It goes in `multiagent`, a top-level field on the agent. The roster doesn't belong on `sessions.create()`, and subagents aren't listed in `tools[]` either.

The order of operations is:

1. Update the coordinator agent so that it has `multiagent` set.
2. Start a session that references that coordinator.

You don't write delegation tools yourself, because the coordinator is given them automatically. Your client still creates one session and reads one stream.